Only the `usage` fields on a Claude API response can establish whether prompt caching is effective. They report tokens written to cache (`cache_creation_input_tokens`), tokens served from cache (`cache_read_input_tokens`) and tokens processed at full price (`input_tokens`). No other signal exists, because the API raises no error when caching stops working. Requests go on succeeding as before, and the one consequence is a higher bill.